Sofia, a business development rep, heard a rumor that a prospect just replaced its chief executive. The plan she generated for that company contains no news at all, and she wonders whether something broke.

An absent news section is consistent with the rules of the Common Room plugin's `generate-account-plan` command, in Anthropic's `anthropics/knowledge-work-plugins` repository. The command treats web search as supplementary. Claude is told to skip it when Common Room data is rich, and to run it when data is thin or the user requests it.

Sofia can therefore ask for the web search explicitly. When it runs, it looks for company news from the last 30 days on funding, acquisitions, product launches, leadership changes and competitive moves. A new chief executive falls under leadership changes, provided the news is within that 30-day window.